You review a colleague's IAM policy for Enterprise Frontier Safeguards setup (beta, Claude Platform on AWS) and every `aws-external-anthropic` action is present. The policy still has a gap if it grants nothing from AWS STS, because the principal needs two actions from that service as well. A principal using `AnthropicFullAccess` wouldn't have this gap, since that policy includes them. To complete the custom policy, add both `sts:TagGetWebIdentityToken` and `sts:GetWebIdentityToken`.